# `validate_tool_output` in the Rust MCP client

`validate_tool_output` is the method that the Rust client of the Model Context Protocol (MCP) "Build an MCP client" tutorial, docs version 2026-07-28, calls to check a tool result against that tool's output schema. An output schema (`outputSchema`) is a JSON Schema that an MCP server can advertise for a tool. Inside `process_query`, the check runs on each successful result, before anything from it is forwarded to Claude.

```rust
self.validate_tool_output(name, &tool_result)?;
```

`name` is the tool's name, and `tool_result` is what `session.call_tool` returned.